Before sharing a new skill with his team, Luis has been checking it by eye, counting characters in the name and hunting for stray capital letters or doubled hyphens. A tool already does this. Agent Skills are validated with `skills-ref`, the reference library found in the `agentskills/agentskills` GitHub repository. Luis points it at the skill's directory:

```bash
skills-ref validate ./my-skill
```

The command checks that the frontmatter of `SKILL.md`, the YAML block at the top of the file, is valid and follows all naming conventions. Those conventions are the ones he was checking by hand: the `name` field must be 1-64 characters of lowercase letters, numbers and hyphens, must not start or end with a hyphen or contain consecutive hyphens, and must match the parent directory name.